**The `decision` resolution**

`{"type": "decision"}` is the `resolution` in the response when a spend limit increase request is approved through the Claude API's Approve Spend Limit Increase Request call. The `decision` variant covers every resolution other than automatic approval: an approve or deny call to the API, an admin's action in claude.ai, or an action by Anthropic. Requests approved automatically under the organization's auto-approval setting carry the `auto_approval` variant instead.